`block_binding` is one of three `thinking` fields, along with `display` and `budget_tokens`, that the Claude API refuses when the thinking type turns thinking off. The two types that do so are `"disabled"` and, on Claude Sonnet 5.5 only, `"between_tools"`. A request that pairs any of the three fields with either type gets a 400 `invalid_request_error` in this form:

```text
thinking.{type}.{field}: Extra inputs are not permitted
```

The braces stand for the thinking type and the rejected field. Sending `type` alone avoids the error.